One of Ibrahim's three parallel Claude sessions has stopped making progress on his mobile app's test suite. He has been watching only the main window, sees no question there, and assumes the helper crashed.

It may be waiting for his approval somewhere else. Ibrahim is running an agent team in Claude Code: a lead session that coordinates the work, plus teammates, which are separate Claude Code instances. A teammate's permission prompt is answered where it appears, and there are two places to look. One is the lead session. The other, for a split-pane teammate, is that teammate's own pane.

Because his teammates are split-pane, Ibrahim switches to the stalled teammate's pane and answers any prompt waiting there. Agent teams are experimental and off by default; setting `CLAUDE_CODE_EXPERIMENTAL_AGENT_TEAMS=1` in `settings.json` or the environment enables them.